**Q: Writing retry logic for Claude API calls. Where do I learn what each failure status means, and what limits I'm up against?**

Two pages cover this. The Errors page, `https://platform.claude.com/docs/en/api/errors.md`, documents the Claude API's HTTP error codes, what each one means and the retry guidance. Base your retry decisions on that guidance.

The Rate Limits page, `https://platform.claude.com/docs/en/api/rate-limits.md`, holds the current limits. They are listed by tier and by model, so there are two things to know before you look up a number: your tier and the Claude model you call. If your service calls several models, check the entry for each one.